**Q: We resell Claude access to other companies. I assumed Claude API user profiles are only for individual people. Is that right?**

No, a profile can stand for a company too. The optional `access_type` body parameter of `POST /v1/user_profiles` picks between two meanings. `application`, which new profiles get by default, marks an individual end-user of a product that your platform builds on the API. `passthrough` marks a company that your platform resells Claude access to, which is your case:

```json
{ "access_type": "passthrough" }
```

Set it explicitly, since omitting it creates an `application` profile. The returned profile normally includes `access_type`, but that field is absent from the response under the legacy `user-profiles-2026-03-24` beta header.